**`egress.mode: closed` has two preconditions**

`egress.mode: closed` limits a self-hosted Claude Managed Agents sandbox to your servers and the dispatcher, with no DNS server. Check two conditions before you choose it. The first applies to every Kubernetes cluster: a sandbox that can reach a DNS server on its own node, NodeLocal DNSCache for example, does not start in this mode. The second applies only to Azure Kubernetes Service (AKS), where `closed` mode carries additional requirements that you must meet first.